A tax specialist who prepares filings for investment funds wonders whether AI is reaching her corner of the back office or only the teams that match records. Morgan Stanley Fund Services (MSFS), which runs critical operations for more than 350 hedge fund clients, shows one firm's spread. As of December 18, 2026, Anthropic reported that MSFS was embedding agents powered by Claude Opus 5.5 across five areas: daily reconciliations, monthly net asset value (NAV) processes, investor servicing, financial reporting, and tax. Her field is on that list alongside the daily and monthly work. The report described the embedding as under way at that date.